Each message in a Model Context Protocol (MCP) prompt template says who is speaking and what is being conveyed. In the 2026-07-28 specification, the speaker is "user" or "assistant" and is recorded in `role`. What is conveyed sits in `content` and can be plain text, an image, audio, a link to a resource or a resource embedded in place, with the `type` values `text`, `image`, `audio`, `resource_link` and `resource`. The data type that pairs these two fields is `PromptMessage`.

```json
{
  "role": "user",
  "content": {
    "type": "image",
    "data": "base64-encoded-image-data",
    "mimeType": "image/png"
  }
}
```